A support engineer at an education startup receives a ticket about one teacher-tools developer and needs to look up that single person's membership in a workspace. Pulling every member and searching through them seems wasteful when she already has the developer's user ID.

The Claude API has an operation for one member: Get Workspace Member, in the organization Workspace Members resource. It is a GET request whose path names both the workspace and the user:

```
GET /v1/organizations/workspaces/{workspace_id}/members/{user_id}
```

She substitutes the workspace's ID for `{workspace_id}` and the developer's ID for `{user_id}`. The trailing `/{user_id}` is what separates this call from List Workspace Members, which is also a GET request but stops at `/members`.